Claude Academy's course "Building with the Claude API" recommends a check to repeat whenever an API project gains a new layer. A layer here means a tool, a data source or a Model Context Protocol (MCP) server. After adding one, and before building the next, the developer asks the running system one question whose answer is already known. The reasoning is that a verified baseline is the only baseline one can debug against. The habit is meant to carry beyond the course's MCP chatbot project.